**I'd like an agent that reads spreadsheets, draws charts and builds a slide deck in Python. Anything to install first in a Managed Agents cloud sandbox?**

The libraries for those jobs are already there, provided the agent runs its code with `python3`. Cloud sandboxes in Claude Managed Agents (beta) pre-install common Python libraries, including:

* **Data:** NumPy, pandas and Matplotlib
* **Documents:** openpyxl, python-docx, python-pptx and pypdf

The catch is the interpreter. These libraries are installed only for the default `python3`, which is Python 3.11. The sandbox also carries Python 3.10, 3.12 and 3.13, and those interpreters don't get the pre-installed set. A script launched with `python3.12`, for example, won't have openpyxl or Matplotlib out of the box. All of this applies to `cloud` environments only.